**`--no-agent-proxy-session-tokens` (Claude Code self-hosted runner)**

The `--no-agent-proxy-session-tokens` flag makes a Claude Code self-hosted runner register directly with Anthropic instead of through the self-hosted Agent Proxy. An environment variable does the same job:

```bash
export SELF_HOSTED_RUNNER_NO_AGENT_PROXY_SESSION_TOKENS=1
```

Before starting a runner with either one, reopen its direct access to the Anthropic API. While that access is open, the runner's sessions can reach the API without the proxy too.